Unneeded tool calls are one way that a Claude app's bill grows while its prompt barely gets longer. A three-word request for thoroughness produced this effect in benchmark measurements: each case cost 39% more because extra tools were called without need. The request read "be maximally thorough". A developer who finds surplus tool calls in transcripts can look for wording of this kind, then test its real effect on the app's own eval.